On Monday, IT at an architecture firm switched on Claude and emailed everyone a login link. By Friday, staff who had poked at it aimlessly were shrugging. The office manager is seeing two pitfalls named in Claude Academy's rollout playbook.

The first is mistaking launch for enablement. Flipping the switch and sending an email does not amount to a rollout; a Claude rollout should be treated as a program that requires change management.

The second is first-impression failure, in which unguided experimentation underwhelms people. The remedy has two parts. Starter use cases are curated for each role, so an architect and an accountant begin with tasks suited to their own work. Champions, the enthusiastic adopters who drive peer adoption in their teams, lead the first sessions.